A farm equipment dealer's parts-lookup chatbot calls Claude through Amazon Bedrock. One service uses an Anthropic SDK, another sets the API version by hand, and both still run a model numbered 4.6. The team has scheduled a sweep to move every service to the newest API version at once.

Those two services have to be left out of the sweep. On Amazon Bedrock, Claude API version `2026-10-21` is available only for Claude 4.7 and later models. Calls to a model numbered 4.6 or lower stay on the API version they use today. For the SDK service, that means remaining on its current SDK version. For the other, it means continuing to send the version it already sends.

The order for getting them onto `2026-10-21` is model first: switch the calls to a Claude 4.7 or later model, and then change the API version.